**Q: How far back can I pull from the Claude Enterprise cost report? Can I skip the start date?**

You can't skip it. On `GET /v1/organizations/analytics/cost_report`, the legacy Claude API cost report for Claude Enterprise organizations (API key with `read:analytics` scope), `starting_at` is a required query parameter. It marks the inclusive start of the range and must be an RFC 3339 timestamp with a timezone, such as `2026-02-01T00:00:00Z`.

Two rules bound how far back it reaches. The value can be no earlier than 2026-01-01T00:00:00Z. On the first page of results, it must also fall on a UTC day no more than 456 days before the current UTC day. Both rules apply together, so 2025 costs can't be requested from this endpoint.